Late-paying clients are the problem a freelance translator hopes to solve with a Go program in which Claude sends reminder emails. She wants to okay each one first. Her first draft inspects Claude's replies in the outer loop and skips any email she dislikes, yet the emails still go out.

She is using the Claude API Go SDK's beta tool runner (`BetaToolRunner`, from the `toolrunner` package), which automates the tool-use loop. The Go runner always runs the tools and appends the assistant message and the tool results, so the surrounding loop cannot refuse a call. The approval belongs in the tool's handler, the function the runner calls, ahead of any work:

```go
if !approved(input.To) {
    return anthropic.BetaToolResultBlockParamContentUnion{}, fmt.Errorf("denied by the user: %s", input.To)
}
// only now call sendEmail(input.To)
```

`approved` is her own function. Handlers for one turn run concurrently, so it must be safe to call in parallel.